# Giving a delegating agent workflow runs: a migration walk-through

A team runs a Claude Managed Agents agent (beta) whose `multiagent` block has the `coordinator` type, with two listed subagents and an advisor model. They now want workflow runs, in which the agent writes a program that runs many agents in the background and combines the results.

A `coordinator` agent can delegate to listed subagents and consult an advisor, but it can neither start workflow runs nor define subagents of its own. The API accepts both `coordinator` and `multiagent_20261001`, and the second type provides the missing abilities. Amazon Bedrock is the exception: it takes only `coordinator` and has no advisor models.

The team assembles one update. They change `type`, copy their agent entries unchanged into `subagents.predefined_agents`, and restate the advisor with its model:

```json
{
  "multiagent": {
    "type": "multiagent_20261001",
    "subagents": {
      "type": "enabled",
      "predefined_agents": [
        { "type": "agent", "id": "agent_01J8XkN5uT3vHpLqRfWdY2" },
        { "type": "agent", "id": "agent_01HqR2k7vXbZ9mNpL3wYcT" }
      ]
    },
    "advisor": { "type": "enabled", "model": "claude-opus-5-6" }
  }
}
```

Nothing in this block mentions `workflows`, yet the team gets workflow runs, because the omitted setting defaults to enabled. `subagents.inline_agents`, which lets the agent define subagents itself, is also missing and also turns on. Had the team wanted only their two listed subagents, they would have set `subagents.inline_agents` to `{"type": "disabled"}` in this same update. The same value keeps `workflows` off.

One engineer then tests in a session opened the day before and sees no difference. That is expected, since the update leaves existing sessions as they were. A session created after the update uses the new block.